A product analyst needs slides on the same launch results for two uses. On Monday she presents to executives in a room, and on Friday engineers will read a version alone at their desks. She wonders whether one file can serve both.

According to the pptx skill in Anthropic's anthropics/skills repository, which guides Claude's work on PowerPoint files, a deck should be built for how it will be used. A live deck gets narration and possibly discussion, and executives in a live meeting need few words and highly visual slides. A pre-read, a deck sent to be read without a presenter, has to carry the whole narrative itself. Detailed, word-heavy slides are sometimes right for subject-matter experts or for offline reading, which describes Friday's readers. Analytical reports lean on charts and tables.